A consultant met with three people from a client company and wants to check whether all of them are attached to the deal in his Salesforce org. No column on the Opportunity record holds that answer, because `OpportunityContactRoles` is a child object. It has to be read with a subquery:

```sql
SELECT Id, (SELECT ContactId, Role FROM OpportunityContactRoles) FROM Opportunity WHERE Id = ...
```

The inner query returns each linked contact's `ContactId` and `Role`, and the `WHERE` clause picks the opportunity by its `Id`. The `crm-autopilot` skill in Anthropic's small-business plugin uses this read to determine whether the participants in an email or meeting are on the opportunity. A participant who is missing is proposed for addition through `OpportunityContactRole` and never added silently.